**Briefing: AWS Infrastructure of the Long-Horizon Coding Agent Demo**

**Subject.** Anthropic's `riv2025-long-horizon-coding-agent-demo`, an archived repository from AWS re:Invent 2025, defines its cloud resources in the AWS CDK stack `claude-code-reinvent`. The definition is in `infrastructure/lib/claude-code-stack.ts`.

**Environments.** The project has effectively a single environment, `reinvent`, which is production. No staging or dev tier exists. The `ENVIRONMENT` variable in the Makefile sets the CloudFormation stack name suffix and also affects secret paths in Secrets Manager. For local work there is `make launch-local`, but it takes a different code path and does not use AWS Bedrock AgentCore.

**Resources in the stack.**

- An ECR repository holds the agent's Docker images, at `<ACCOUNT_ID>.dkr.ecr.<REGION>.amazonaws.com/<projectName>-<environment>`.
- An EFS file system gives the agent a workspace that survives container restarts.
- Secrets Manager stores the GitHub token and other secrets.
- The CloudWatch log group is `/aws/bedrock-agentcore/runtimes/<YOUR_RUNTIME_ID>-DEFAULT`.
- Two S3 buckets exist, one for screenshots/CDN and one for deploy-preview.
- Two CloudFront distributions serve the screenshots CDN and the generated app preview.
- The IAM roles are `claude-code-agentcore-role` for the container and a GitHub Actions OIDC role.

**Deployments.** Two GitHub Actions workflows fire on a push to `agent-runtime`, the branch that serves as the output target for the current build. `deploy-preview.yml` builds the app that the agent generated, deploys it to S3/CloudFront and posts the resulting URL on the GitHub issue. `deploy-infrastructure.yml` runs CDK synth/test/deploy, records `deploy-state` in SSM (AWS SSM Parameter Store) and then triggers the frontend build.